**On-call question: fallback is enabled, a customer still saw a declined request. In what order do I rule things out?**

Go by frequency. Fallback retries a refused Claude API request on another model, and a refusal usually survives it for one of five reasons, listed from most to least common:

1. Every model declined the request.
2. The refusal's category is one that server-side fallback excludes.
3. Server-side fallback is set to `"default"`, and that routing has no recommended model for the category.
4. The fallback model couldn't run.
5. The request went out without fallback at all.

The response itself is where you find the cause, so read it before changing configuration. Once you know the reason, send the request to another model from your own code, provided the category allows a retry.